**Python, Node.js and a pinned Claude Code in one agent container**

A container for a Python Claude Agent SDK agent holds the agent code, the SDK, Node and a place for sessions. The "Hosting your agent" cookbook of May 22, 2026 gets Python by starting from `python:3.11-slim`, works out of `/app`, and gets Node.js by running the `setup_20.x` script from NodeSource. Claude Code is fixed to an exact release and installed globally with npm. The image that results is named `research-agent`.

```bash
npm install -g @anthropic-ai/claude-code@2.1.140
```